`sample()` in the Claude Cookbook's Python agentic search harness runs one question to completion on the Claude Messages API. It loops for up to `max_turns`, which defaults to 100 in that code. On each turn it adds `input_tokens`, `output_tokens` and `cache_read_input_tokens` from the response's `usage` to running totals, and it counts tool calls by counting content blocks of type `server_tool_use`.

```python
usage["input_tokens"] += response.usage.input_tokens
usage["output_tokens"] += response.usage.output_tokens
usage["cache_read_input_tokens"] += (
    getattr(response.usage, "cache_read_input_tokens", 0) or 0
)
tool_calls += sum(
    1 for b in response.content if getattr(b, "type", "") == "server_tool_use"
)
```